# How to Look Up an Anthropic Federation Rule with Terraform

The `anthropic_federation_rule` data source reads a federation rule, the authorization rule that ties an external OIDC identity to Anthropic. It belongs to the Anthropic Terraform provider, which is public beta software.

**1. Declare the provider.** `terraform init` installs it from the Terraform Registry for a configuration that uses this source address.

```hcl
terraform {
  required_providers {
    anthropic = {
      source = "anthropics/anthropic"
    }
  }
}
```

**2. Identify the rule.** Two arguments exist, both optional. `federation_rule_id` takes the rule's ID. `find_one_by` takes filters: `issuer_id` narrows the search to rules that reference that federation issuer, and the boolean `include_archived` adds archived resources and defaults to false.

```hcl
data "anthropic_federation_rule" "by_id" {
  federation_rule_id = var.federation_rule_id
}

data "anthropic_federation_rule" "by_issuer" {
  find_one_by = {
    issuer_id        = var.issuer_id
    include_archived = true
  }
}
```

**3. Confirm that it is the intended rule.** Read `name` (the admin-chosen slug) and `description` (optional free text). Compare `issuer_id`, the tagged ID of the issuer whose tokens the rule accepts, and `issuer_name`, the issuer's display name at the time of the read.

**4. Check what it grants.** `oauth_scope` holds the OAuth scopes granted on the minted token, separated by spaces.

**5. Check its status and history.** A value in `archived_at` means that the rule is archived and rejects token exchange, which is worth checking after a lookup with `include_archived = true`. The attributes `created_at` and `updated_at` tell when the rule was created and last updated. `created_by_actor_id`, `updated_by_actor_id` and `archived_by_actor_id` name the actor behind each action with a tagged ID prefixed `user_` or `svac_`.